The `downloads` array in `_meta["io.modelcontextprotocol/files"]` is how a Claude connector's tool returns files. It belongs to the experimental MCP File Uploads and Downloads extension, so expect breaking changes. Add one target per file. The result only says where the file is, and Anthropic's servers get it from there. Describe the file in `content` as well, and in `structuredContent` if the result has that field.

```json
"content": [{ "type": "text", "text": "Offering q3-orders.csv for download." }],
"_meta": {
  "io.modelcontextprotocol/files": {
    "downloads": [
      {
        "name": "q3-orders.csv",
        "mimeType": "text/csv",
        "size": 20971520,
        "url": "https://download.example.com/d/01JD3V9P4Q?sig=...",
        "credentials": "omit"
      }
    ]
  }
}
```